To stop Claude from picking the wrong person, the author of a hospice's medication delivery planner wants the function to accept only names on the current ward roster, and to fix one field to a single patient's diagnosis. In JSON Schema terms, the roster would be an `enum` (a list of allowed values) and the fixed field a `const`.

With strict tool use (`strict: true`) under HIPAA, neither may hold protected health information (PHI). Both kinds of value become part of the compiled schema, which the Claude API caches without the PHI protections given to prompts and responses. The roster belongs in the prompt, while `enum` stays limited to neutral choices, as in this tool definition for the Python SDK:

```python
{
    "name": "plan_delivery",
    "strict": True,
    "input_schema": {
        "type": "object",
        "properties": {
            "patient": {"type": "string"},
            "round": {"type": "string", "enum": ["morning", "evening"]},
        },
        "required": ["patient", "round"],
        "additionalProperties": False,
    },
}
```